Expiry, in the Claude Files API, is the point in time set at upload after which a file can no longer be referenced: a Claude API message that refers to an expired file fails. Go developers set it with `ExpiresInSeconds` on `anthropic.FileUploadParams`. The failure of those messages doesn't make expiry a guaranteed-deletion control. Anyone planning to rely on it for data handling should first read the File expiration section of `https://platform.claude.com/docs/en/build-with-claude/files.md`.